A procurement manager at a furniture wholesaler wants Claude for her company but dislikes being pushed into a chat with software when she would rather speak to a person. Anthropic leaves that decision to her. In an article dated September 30, 2026, Carl Johnson, a sales development leader at Anthropic, described a Claude-powered buying agent that his sales team built on Claude Managed Agents (beta), a platform that hosts and runs agents. The buying agent takes a prospect from "I want Claude for my company" to a completed purchase, answering questions and getting them through checkout. Johnson wrote that the team intentionally left the experience opt-in. At the start, each customer chooses whether to talk to the agent or to a sales rep, based on preference, so the procurement manager can pick a rep.